**Surely only the top-tier Claude models get the memory tool? I'd like to run a Haiku model and figured I'd have to go without.**

Model tier doesn't gate it. The Claude memory tool, which lets Claude save files and read them back across conversations, is Available for all models on the Messages API. The supported list includes `claude-haiku-5-5` and `claude-haiku-4-5-20251001` alongside models such as `claude-sonnet-5-6` and `claude-opus-5-6`.

Your choice of model does matter in one other place, which is zero data retention (ZDR). The memory tool is ZDR eligible, but restrictions apply to Covered Models. Availability and ZDR are separate questions: any model can use the tool, while the ZDR terms depend on whether the model is a Covered Model.